Every Friday, Hamid screenshots the company login settings for his engineering firm's Claude organization and compares them with the previous week's to see what his fellow administrators altered. It is slow, and it misses changes that were reverted.

Claude's Compliance API activity feed records these edits as `org_idp_connection_updated`, meaning an identity provider connection's settings were changed:

```
GET /v1/compliance/activities?activity_types[]=org_idp_connection_updated
```

Each record carries `idp_connection_id` (for example "idpc_01Ab..."), `display_name` (the connection's name after the change) and `action`, which says which setting was changed. `action` has four values: `"renamed"`, `"shown_at_sign_in_changed"`, `"sso_restricted_to_scim_directory_members_changed"` and `"unspecified"`. Since `display_name` shows the name after the change, Hamid groups records by `idp_connection_id` so that a renamed connection keeps a single history.